Picture a Model Context Protocol (MCP) tool that returns an animated GIF, or a large batch of screenshots at once. Even with a supported model such as `claude-opus-5-6` and the `mcp-client-2026-11-21` header, some of that output may arrive as `text` placeholders. Moving images, very small ones, formats beyond JPEG, PNG, GIF, and WebP, oversized images and too many images are all grounds on which the beta MCP connector in the Messages API can leave images out.